**Subscribing to a user's video on Windows**

Subscribing to video in the Zoom Meeting SDK for Windows takes two arguments, a `uint32_t userId` and a `ZoomSDKRawDataType`, passed to `subscribe`. The subscription is ended with `unSubscribe()`, and the resolution is chosen by giving a `ZoomSDKResolution` to `setRawDataResolution`. An `SDKError` comes back from all three. Reading values back uses `getSubscribeId()` for the `uint32_t` user ID and `getResolution()` for the `ZoomSDKResolution`. According to the Zoom plugin in Anthropic's knowledge-work-plugins repository, the interface that provides these methods is `IZoomSDKRenderer`.